**`srt-win acl forget` and pending write grants**

`srt-win acl forget` succeeds even when a kept write grant, a write root's grant retained between sessions of Anthropic Sandbox Runtime (srt) on Windows (alpha), lies on an unreachable volume. Examples are an unattached disk, a drive with no media, a locked BitLocker volume and a share that does not answer. The grant is listed as pending. The next session start, `forget` or uninstall removes it once the volume is back, wherever the directory has moved on it. For a volume that will not return, only `srt-win acl forget --drop-pending <path>` gives the record up, saying what it leaves behind.